**Lecture notes: turning a Claude reply into data a program can trust**

A program that reads model output fails when the text is not valid JSON or has the wrong shape. The Claude API addresses this with structured outputs: you supply a JSON schema, Claude's response is held to it, and a response that finishes normally is valid and parseable. Nothing new goes into the tool list. Structured outputs extend parts of the Messages API that already exist, namely the response format, the validation of tool parameters, or both.

The name covers two features, and the choice depends on which text your code consumes.

1. JSON outputs, set through `output_config.format`, control the format of Claude's reply. Use them when the answer itself is what you parse.
2. Strict tool use, set with `strict: true` on a tool, holds the inputs Claude passes to that tool to the tool's schema. Use it when a function downstream depends on well-formed arguments.

For JSON outputs there are two call paths. The recommended one is `client.messages.parse()`, because it checks the response against your schema for you. The other is `messages.create()`, where you pass `output_config: {format: {...}}` yourself.

Students reading SDK examples often meet a parameter called `output_format` and wonder whether it is a third feature. It is a convenience that some SDK methods accept, `.parse()` among them. At the API level the canonical parameter is `output_config.format`, and that is the one to use with `messages.create()`.

The phrase "finishes normally" carries weight. A response with `stop_reason: "refusal"` may not match the schema, and one with `stop_reason: "max_tokens"` may be incomplete, so check the stop reason before relying on the JSON.